**My understanding is that the clinical-trial-protocol skill's NIH/FDA template doesn't force one method for judging whether an adverse event is linked to the treatment. Is that correct?**

Yes. The template in Anthropic's clinical-trial-protocol skill notes that some protocols use a binary assessment (related/not related) while others use a scale of relatedness. What it does require is that every adverse event has its relationship to the study intervention or to study participation assessed, at a level of specificity appropriate to the study design, and that the protocol describes the method used for determining that relationship.